An interior designer, Hana, knows she has plenty of contacts saved in HubSpot. She asks Claude to prioritize her prospects, and not one of them qualifies. She needs to know what went wrong before she plans her morning calls.

The lead-triage skill in Anthropic's Small Business plugin covers this case. If zero leads match its filter, it tells Claude to explain why, to offer to check which lifecycle stages are in use, and not to fabricate a list. The filter takes contacts whose `lifecyclestage` is `Lead` or `MQL` and whose `hs_lead_status` is not `Unqualified`, so contacts stored under other stages do not match it.

A HubSpot portal with zero contacts in any stage is handled differently. There the skill has Claude say in one line that the portal is empty and skip any diagnosis of stages. Hana's portal holds contacts, so she gets the explanation and the offer.